**The Voila API Plugin: Scope and Organization**

Voila API is a plugin listed in the Claude plugin marketplace. Its listing describes it as "a definitive integration guide for the Voila API by The Despatch Company." The API in question handles shipping operations, and the plugin exists so that Claude can help with them.

According to the listing, the plugin equips Claude with knowledge in three areas: Voila's REST API schemas, its shipment workflows, and its courier management capabilities. That knowledge covers shipment creation, real-time tracking, manifesting, collections, webhooks and pricing.

Shipment workflows come in three forms, and the plugin supports all of them. The first is Smart Shipping, which the listing glosses as automatic courier selection. The second is Manual Selection, and the third is Bulk Asynchronous processing.

The reference material is arranged by endpoint category. The listing counts nine categories of endpoint documentation:

1. Authentication
2. Couriers
3. Labeling
4. Tracking
5. Smart shipping
6. Pricing and services
7. Webhooks
8. Utilities
9. Third-party integrations

Several of these categories share a name with a topic in the plugin's stated coverage. Tracking, webhooks and pricing appear both among the subjects that Claude learns about and among the nine documentation categories. Smart shipping is at once a documentation category and one of the three workflows. Manifesting and collections, by contrast, are named as covered topics without being category titles, and neither Manual Selection nor Bulk Asynchronous processing gives its name to a category.